A site reliability engineer wants to pause the flow of Claude trace data to a collector during maintenance. Her organization runs on Claude Platform on AWS, so she has AWS access keys at hand, while the command that a friend shared with her expects an Anthropic API key.

She needs Update a Telemetry Destination from the beta Claude API, which changes the OTLP/HTTP endpoint record that receives OpenTelemetry spans. On Claude Platform on AWS, curl signs this request with AWS SigV4 instead of sending a Bearer API key. Two options replace the `Authorization` line, and the signing service name is `aws-external-anthropic`:

```bash
--aws-sigv4 "aws:amz:$AWS_REGION:aws-external-anthropic" \
--user "$AWS_ACCESS_KEY_ID:$AWS_SECRET_ACCESS_KEY"
```

The same request also carries the `x-amz-security-token` and `anthropic-workspace-id` headers. To pause deliveries, her body is `{"state": {"type": "disabled"}}`. Spans produced while the destination is disabled aren't delivered later.